**Q: As far as I know, a prompt that a Claude Code mod submits always sits there until the current turn finishes. Any way around that?**

That limit was lifted in Claude Code 2.1.333 (November 30, 2026), which added `wait: false` to `$.prompt.submit` for mods. With `wait: false`, the prompt enters the running turn at its next step instead of waiting for the turn to end.

The release also addressed who is credited with starting a turn. It added `consent` to `$.prompt.submit`, along with `next.origin.isByPerson`. A prompt that the mod sends in answer to the user's press, typed command or answer counts as a turn that the user started.